**Telling Claude Tag's task work from its ambient replies**

To find out whether a Claude Tag message in Slack came from a session handling a specific task or from Claude's general presence in the channel, read the sender's name. A bracketed label such as `Claude [reviewing the launch checklist]` means a working session is handling that task in its thread, and the label changes with every task. When the sender is plain "Claude", the message comes from Claude's ambient presence, which also produces the replies Claude posts without being tagged.